**The `office_agent.*` counter namespace**

`office_agent.*` is the namespace of counter metrics produced by Office agents, Claude's add-in for Microsoft Office. It routes to Anthropic only, so a custom OpenTelemetry collector, whether set up by a Claude Enterprise organization or by a direct-provider deployment (Amazon Bedrock, Google Vertex AI, or a gateway), receives no metrics. The signals are still available to the organization: every counter increment also appears as a span event on the active span, inside the traces that the collector does receive.